The morning desk-booking summary for a coworking space has stopped arriving. Its developer lists the job's history, expecting a failure entry, and finds that the list simply ends last Thursday.

```python
for run in client.beta.deployment_runs.list(deployment_id=deployment.id):
    print(run.created_at, run.session_id or run.error.type)
```

This Python loop reads deployment runs, the records of trigger attempts for a scheduled deployment in Claude Managed Agents (beta header `managed-agents-2026-04-01`, set by the SDK). One cause of such silence is the loss of the deployment's agent. When that agent is archived or deleted, no run is recorded and no further sessions are created, so filtering with `has_error=True` reveals nothing either.

The deployment itself becomes archived, which is terminal: in the same operation if the agent was archived, at the next scheduled trigger if it was deleted. The change is delivered as a `deployment.*` webhook event, so monitoring should watch those as well.